An IT administrator makes her company's Claude Code policy file readable only by root. She expects launches to fail for ordinary users, yet their sessions open normally, and the policies in that file aren't applied.

Claude Code handles failures of managed settings, the policies an organization deploys, according to their cause. A read that the operating system denied, such as on a root-only file, doesn't trigger the `Unable to read managed policy settings.` exit. The session starts without that source's policies. That exit is for a source that exists but can't be read for a reason such as an I/O error, when no other admin source supplies a policy. Before v2.1.285, a denied read produced the exit too.

A source that can't be parsed also stops Claude Code, with a different message that names the source and says `Managed settings document could not be parsed as a JSON object`.